**Composer packages for Claude Managed Agents? Is there a separate agents library?**

You use the regular Anthropic PHP SDK, and you install Guzzle alongside it. One Composer command pulls in both:

```bash
composer require "anthropic-ai/sdk" "guzzlehttp/guzzle"
```

The Managed Agents calls are then reached through the SDK's client class, `Anthropic\Client`, under its `beta` namespace: `$client->beta->agents`, `$client->beta->environments` and `$client->beta->sessions`. Check which version Composer resolved, too. Anthropic's PHP examples for Managed Agents need SDK 1.0.0 or later, and releases before that require a `type:` argument on most `::with()` calls.